What does a program need in hand before it can enter a Zoom call? Mei, a backend developer at a design agency, is writing the first part of a note-taking bot and wants to collect everything up front.

The Zoom plugin's Meeting SDK Bot (Linux) guide calls this the pre-join stage, and it runs on the Zoom REST API. The bot first gets the meeting schedule and stores the meeting number, password and start time:

```bash
curl "https://api.zoom.us/v2/meetings/{meetingId}" \
  -H "Authorization: Bearer YOUR_ACCESS_TOKEN"
```

Next it gets a user's OBF token. OBF stands for "on behalf of": the token lets the bot join on behalf of that Zoom user. The guide's automatic join-and-recording flow allows either of two token types at this step, an OBF token or a ZAK token. With the schedule and a token, Mei's bot can move on to joining.